**Decision guide: where a constraint should live when subagents fold**

Anthropic's single-agent-loop-kit repository includes an example plan from an audit, dated 2026-10-08, of a sample support desk for a made-up retailer. The plan folds subagents, meaning that it moves their work into one main agent, and along the way it handles four kinds of constraint differently.

**Is a hard limit enforced only by a prompt?** The plan moves it into the tool. For the returns fold, it is a hard requirement that `create_return` refuse ineligible orders in code. A direct tool call that bypasses the model checks the refusal, and tasks t05 and t06 of the end-to-end golden eval cover the model path. Who signs off on moving the eligibility check into `create_return` remained an open question for owners.

**Is it an output rule?** The account prompt forbids printing a full street address. Here the plan does not decide; it asks owners whether masking the address in the `get_account` output is acceptable in place of relying on the prompt.

**Is it a gap in the existing plumbing?** The function `subagents._run_tools` forwarded any tool name to the backend instead of only the agent's declared tools. The plan labels this pre-existing and offers two routes: let it vanish as the remaining subagents fold, or fix it on its own.

**Does an outside party set it?** Then the subagent stays. The `claims` agent received the verdict `keep` because, in the sample scenario, the insurer Harbor Mutual runs it and the contract requires the claim transcript to be the customer's own conversation with its agent. The handoff was retained.